**`x-amz-security-token` and `anthropic-workspace-id` on AWS**

`x-amz-security-token` and `anthropic-workspace-id` are the two headers that the Create Environment example for Claude Platform on AWS adds to its beta `POST /v1/environments` request. The first carries the AWS session token from `$AWS_SESSION_TOKEN`, and the second carries the workspace ID from `$ANTHROPIC_AWS_WORKSPACE_ID`. They accompany the content type, version and beta headers:

```bash
-H 'Content-Type: application/json' \
-H 'anthropic-version: 2026-10-21' \
-H 'anthropic-beta: managed-agents-2026-04-01' \
-H "x-amz-security-token: $AWS_SESSION_TOKEN" \
-H "anthropic-workspace-id: $ANTHROPIC_AWS_WORKSPACE_ID"
```